**I'm writing my first MCP server and want to expose some files as resources. What's the bare minimum each resource entry needs?**

Two fields. In the Model Context Protocol (MCP) 2026-07-28 schema, the `Resource` type describes a known resource that the server is capable of reading, and it requires only `name` (a string) and `uri` (a string holding the URI of the resource). A minimal entry looks like this:

```json
{
  "uri": "file:///project/README.md",
  "name": "README.md"
}
```

Everything else on `Resource` is optional: `icons`, `title`, `description`, `mimeType`, `annotations`, `size` and `_meta`. You can start with the two required fields and add the others when you have something to put in them, such as `mimeType` when the server knows the MIME type or `size` when it knows the byte count.